**Q: Which trends does the S&P Global funding digest look for?**

Six of them, all examined before the slide is designed. The funding-digest skill in S&P Global's partner-built plugin (anthropics/financial-services repository) has Claude compare total capital deployed in the period with what is typical, but only if historical data is available. Claude also identifies the hottest sub-sectors by number of rounds and by capital, and checks the round stage distribution to see whether early-stage or late-stage deals dominate. The remaining three trends are the most active investors across the digest, geographic concentration, and valuation direction, meaning whether pre-money valuations are compressing or expanding.